# Incident review (illustrative): a save succeeded, but Anthropic couldn't write

**Setting.** An organization used an Amazon S3 bucket as customer-owned storage for Enterprise Frontier Safeguards (EFS, in beta). The bucket had been set up with CloudFormation and fixed IAM role names.

**Sequence.**

1. An administrator detached the bucket from its last workspace, and its status became `draining`.
2. An infrastructure engineer deleted the stack `anthropic-storage-<organization ID>`, the name that a setup with fixed role names uses. Other setups use `anthropic-storage-<RoleDigest>`. The bucket and its key survived, but the IAM roles that gave Anthropic access were gone.
3. A second administrator selected the bucket for a workspace again, and the save went through.
4. The engineer deployed the template again, which did not bring Anthropic's access back.

**Why the save passed.** With fixed role names, and also on Claude Platform on AWS, Anthropic runs no check on a Draining bucket ahead of the save. A successful save there proves nothing about write access.

**Where the team went wrong.** The stack was deleted too early. A `draining` bucket never changes status on its own: it leaves that status only when it is attached again or when its External Storage, Anthropic's record of the bucket, is deleted. The bucket and Anthropic's access have to stay in place until that delete finishes. An organization unable to delete the External Storage should speak with its Anthropic account team before it removes access.

**Actions.**

- Leave a bucket unselected for as long as its roles are missing.
- After a CloudFormation stack is deleted, contact the Anthropic account team before selecting the bucket, since redeploying doesn't restore access. Terraform behaves differently: a later apply creates the roles again.